A restaurant owner wants the prices and dish names in an existing Word menu changed, and his daughter, who studies programming, asks what steps turn the original file into the updated one.

The editing workflow of the docx skill in Anthropic's claude-agent-sdk-demos repository begins with Claude reading the reference file `ooxml.md` completely. Since a `.docx` file is essentially a ZIP archive of XML files, the next step is to unpack it into a folder:

```bash
python ooxml/scripts/unpack.py <office_file> <output_directory>
```

Claude then creates and runs a Python script that uses the Document library, the skill's Python library for manipulating OOXML, following the "Document Library" part of `ooxml.md`. Last, it packs the folder back into a Word file:

```bash
python ooxml/scripts/pack.py <input_directory> <office_file>
```

In the pack command the folder comes first and the Word file second, the reverse of the unpack command.